`agent.message` and `agent.thinking` are the values that the optional `event_deltas[]` parameter takes on StreamEvents, the server-sent events (SSE) endpoint for a session in the Claude Managed Agents beta. Supplying the parameter opts the client in to two live-preview event types, `event_start` and `event_delta`:

```
GET /v1/sessions/{session_id}/events/stream?event_deltas[]=agent.thinking
```

The parameter belongs to the streaming endpoint. Because previews are opt-in, a client that wants them has to ask for them on its StreamEvents request.